Two services power a knitting-pattern marketplace. One rewrites pattern text through the OpenAI-compatible chat endpoint. The other stores charts as Files and runs Managed Agents sessions over them. The developer wonders how much access each one should get.

With Workload Identity Federation, each service exchanges its identity provider's JWT for an Anthropic token under a federation rule, and the rule's `oauth_scope` sets the token's reach. Two scopes overlap here. Both `workspace:inference` and `workspace:developer` allow Messages, including streaming and token counting, and Models in the rule's workspace.

They differ beyond that point. `workspace:inference` stops at the inference endpoints, a group that includes the OpenAI-compatible chat endpoint, so it fits the rewriting service. `workspace:developer` spans every non-administrative Claude API endpoint in the workspace, including Managed Agents and their sessions, Files, and Skills, so the chart service needs it.